Prefix check failures on Claude Opus 5.6 have two default outcomes, depending on how the request is sent. The check confirms that the `system` prompt, `tools` and messages before a returned thinking block haven't changed. An ordinary Messages API request that fails it receives a 400 error saying the block is "bound to a different conversation". An item inside Message Batches gets no error by default, and the API can drop the failing thinking blocks instead.